**What the Models API is for**

The Models API gives code a way to ask about Claude models directly. Through it, a developer can query a model's limits and capabilities from a program rather than reading them off a documentation page. For Claude Opus 5.6 (`claude-opus-5-6`), the documented limits include a 1M-token context window and 128K tokens of max output. Anthropic's reference for the Models API is part of the Claude API documentation at https://platform.claude.com/docs/en/api/models/list.